A bike-share operator streams Claude activity events into its monitoring system around the clock. Last time the team swapped credentials, they removed the old one first, and the stream broke until a deploy finished.

Deleting a key takes effect on the next request, so order decides whether the Compliance API integration stays up. The same sequence works for Compliance Access Keys and Console Admin API keys:

1. Create a new key whose scopes match the old one, such as `read:compliance_activities` for an Activity Feed pipeline.
2. Point the integration at the new key.
3. Confirm that its calls succeed.
4. Delete the old key last.

A Console Admin API key has no selectable scopes, and its replacement may reach more than the original. If the Safety Cases API is available to the organization at creation time, the new key also receives the Safety Cases scopes.